`/insights` is a Claude Code command that reports on how you work rather than on how many tokens you've consumed. It analyzes recent sessions on the machine where you run it and writes an HTML report. The report covers what you work on, friction points such as misunderstood requests or buggy code, and suggestions for using Claude Code more effectively. Sessions from other devices and from claude.ai are not part of the analysis.